A travel agency's assistant submits a group booking to a partner system that takes minutes to confirm. The application has told Claude the call is still running, using a `tool_result` block with `status: "running"`. Claude has finished checking hotels and has nothing left to do, and the developer wonders how it is supposed to pause.

Async tools on the Claude Messages API use a wait tool for this moment. The application declares it in `tools` and answers calls to it. Claude calls the wait tool when it has nothing else to do or say until a result arrives.

Claude may also end its turn, for example to answer the traveler's question. The loop should handle both cases. In either one the booking call keeps running until its outcome arrives in a later message.